During a month of leave, warehouse supervisor Dele wants the panel on his home screen to stop reading a work app he linked to Claude. He would rather pause it than throw it away, but it holds a list he typed in.

The panel is a widget made with Claude for Android (beta on the Pro, Max, and Ultra plans), and its Permissions screen is where he takes back access. He opens the widget's page, taps the menu at the top, taps "Permissions," and turns off the switch. The widget pauses until he taps "Allow" again.

His list won't survive the pause. If a widget uses a connected app or a scheduled task's data, taking back its access under Permissions erases the data entered into it, which is why the Claude app asks first. Dele should copy the list before confirming.